**The sandbox and the web tools are separate**

The sandbox of a Claude Managed Agents session (beta header `managed-agents-2026-04-01`) does not execute `web_search` or `web_fetch`. Anthropic's servers run both tools. As a result, a self-hosted environment puts no limit on the sites they reach, and neither does `unrestricted` networking. The one environment setting that carries over to them is `allowed_hosts`, the host list of a cloud environment, and it applies only when that cloud environment's networking is `limited`. Per-tool domain lists on the agent can narrow the tools further.